Before retiring a Slack channel, a seed distributor's script strips out every plugin, skill and channel manager, on the theory that leftovers caused the server error it saw last week. The extra step is slow, and the developer wonders whether it is needed.

It isn't. In the Claude Tag API, a beta open to Claude Enterprise organizations only, a channel's plugins, skills and channel managers don't stop a removal.

The server error has a different cause. A `503` on a channel removal means that the API couldn't read the settings that it needs to check whether Claude is on. It removed nothing, and the right response is to send the same request again. The script can drop the stripping step and retry on `503` instead. A `400` is different: with `slack_channel_enabled`, Claude must first be turned off on the channel itself.